Seven basic facts about a role are gathered in one place in the offer letter: its title, its department, the name and title of the manager it reports to, whether it is full-time or part-time, whether its FLSA status is exempt or non-exempt, when it starts, and where the work happens. The location can be an office address, remote, or hybrid with on-site days stated where that applies. In the job-post-builder offer letter template from Anthropic's Small Business plugin, this is the Position Details table.